The valuation football field chart in the initiating-coverage skill's Task 3 workflow, from Anthropic's anthropics/financial-services repository, draws each method's low-to-high price range as a horizontal bar. DCF (discounted cash flow) is blue, trading comps are green and precedent transactions are orange. A red dashed vertical line marks the current price, and a black solid vertical line marks the price target.